Dmitri juggles several pieces of work on a mobile banking backend. On Monday he worked with Claude Code on restructuring the login code, and since then he has had three unrelated conversations. Now he wants Monday's conversation back, and it is no longer the latest one.

The flag for this in the Claude Code CLI is `-r`, which resumes a specific session identified by its ID or its name. The form is `claude -r "<session>" "query"`, where the first quoted value picks the session and the second is the prompt to send. His session is named `auth-refactor`, so he runs:

```bash
claude -r "auth-refactor" "Finish this PR"
```

A session ID works in the same position as the name. By contrast, `claude -c` continues only the most recent conversation in the current directory.